A startup founder asks his lawyer why getting a copied blog post removed involves so many checkpoints when the process itself is quick and costs little.

The `/ip-legal:takedown` skill, in the ip-legal plugin of Anthropic's anthropics/claude-for-legal repository, answers in its statement of purpose. It describes the DMCA §512 notice-and-takedown system as "fast, cheap, and consequential in equal measure." A takedown is a sworn statement under penalty of perjury that gets content pulled with no judicial review. A counter-notice is another sworn statement, one that consents to federal jurisdiction and puts the content back. Both decisions can become litigation, the skill says.

For that reason it attaches guardrails to each move. The founder's request would run through `/ip-legal:takedown --send`, which includes a fair-use gate and then a loud perjury / §512(f) gate before delivery.